A machine learning engineer wants to swap in a newer model but fears breaking an agent that customers depend on. Outtake handled this risk with evals, which are evaluations of how an agent performs on test scenarios. The team integrated agent evals from the very beginning of building the Recon Agent, its cyber investigator on Claude, and arrived at a strong eval suite that runs many scenarios at once.

With that suite, Outtake could make sweeping changes, such as model upgrades and full memory-system refactors, safely and with confidence.

Anthropic's July 2026 article on Outtake explains why this mattered in its field: inexpensive, responsive iteration is particularly crucial in cybersecurity, because attackers adapt the moment they learn a defensive tool exists.